**So I ran the Claude Code install command on Windows, a huge wall of code scrolled past, and then nothing got installed. What was all that?**

That wall was the install script itself. You ran the half of the command that downloads it and left off the half that executes it.

In PowerShell, `irm https://claude.ai/install.ps1` by itself just displays the downloaded script in the terminal. Piping it to `iex` is what runs it:

```powershell
irm https://claude.ai/install.ps1 | iex
```

CMD has a similar trap: `curl -fsSL https://claude.ai/install.cmd` with no `-o` shows the batch script on screen and never saves it. The complete CMD command for Claude Code is:

```batch
curl -fsSL https://claude.ai/install.cmd -o install.cmd && install.cmd && del install.cmd
```